**Qt vs GTK: build system, look and learning curve**

The Qt vs GTK table in the Zoom plugin's "SDK Wrappers and GUI Integration" guide, from Anthropic's knowledge-work-plugins repository, ends with three rows about Linux Zoom SDK desktop apps. For the build system, Qt apps use CMake or qmake and GTK apps use CMake. For look and feel, Qt is platform-native and GTK follows the GTK theme. For the learning curve, the guide rates Qt and GTK the same, at moderate.